**I turned on "Required" for our cost code tag, so I figured every Claude project we have would now be forced to get a value. The older ones are still blank. Did I do something wrong?**

Nothing went wrong. In the project tags beta on Claude Enterprise plans, the "Required" toggle applies only to new projects created on the web. Projects that already existed aren't affected.

To tag an older project, someone with "Can edit" access opens it, clicks "Add tag" under Tags, selects the tag, and picks or enters a value. The Admin API, also in beta, can set a project's tags too. Spend counts toward a tag only once the tag takes effect, which takes about two hours, and earlier spend in that project doesn't count toward it.